**Q: Can I see which environment variables a Claude Code mod touches without reading all its code?**

For variables that it handles through `$.env`, yes. Point the validator at the mod's directory:

```bash
claude plugin validate ./first-mod
```

The output can include `env reads:` and `env writes:` lines, which list the environment variables that the hooks module (the mod's entry file) reads or sets with `$.env`. A matching pair exists for stored values: `state reads:` and `state writes:` list the `$.state` values the module reads or writes. Here `$` is the mods API, the object Claude Code passes to every hook. The command works by static analysis, so the mod's code doesn't run and no session starts. Mods need Claude Code v2.1.287 or later.